For Claude to moderate user content, it has to read an application's requirements correctly, and those requirements arrive through the prompt. In Python, the list of unsafe categories (labels such as "Hate" or "Violent Crimes") is first turned into newline-separated text:

```python
unsafe_category_str = "\n".join(unsafe_categories)
```

That string is placed between `<categories>` and `</categories>`, while the text under review goes between `<message>` and `</message>`. An instruction at the top asks Claude to determine whether the message warrants moderation given those categories. Anthropic's Claude API example wraps this pattern in a function called `moderate_message(message, unsafe_categories)`.